HIPAA readiness, when enabled for an organization, changes how long the Compliance API's local session transcripts are kept. Local sessions are the ones that run on users' machines, and their transcripts are retained for 30 days in such an organization. By comparison, local session transcripts otherwise last 6 years by default, or for the organization's custom conversation retention period when a finite one is set.